Claude Fable 5.1 at `high`, its default effort, solved 92.3% of Anthropic's SWE-bench Pro subset in a single run, at $1.19 USD per solved task. The extra spend bought no measurable gain over Claude Opus 5.5, which solved 92.8% at its default `medium` for $0.22 USD, about a fifth as much. The two scores match inside run-to-run noise. Both models largely saturate this subset, whose scores are not comparable to the public leaderboard.